**A row that needed three tries**

One result in a Claude API eval arrives only after two transient errors and two retries. If the row says nothing about that, the retries cannot be separated from the latency figure, and the invoice is the sole sign that extra requests were sent. Storing the number 3 on that row fixes both problems. The value stored is the attempt count, and every row should carry one.